The Orla connector for Claude writes exactly four things to a user's books in the Orla bookkeeping service. It records a transaction. It corrects the category, payee or note on a transaction. It sets the limit of a budget. It records a shared expense. Orla's listing in the Claude marketplace gives these four as the connector's write actions, next to a broader set of data that it reads.